Two partners at a small translation agency disagree about a city proposal. One line says vendors "should" have prior municipal clients, and they have none. One partner wants to drop the bid, while the other thinks they can still compete.

Guidance in Anthropic's Small Business plugin settles how to read it. The go/no-go reference of its grant-rfp-writer skill says to distinguish "must" from "should." Evaluators are usually required to reject a bid on a missed "must," but they are merely allowed to score down a missed "should."

So the missing municipal clients may cost the agency points without ending its chances, whereas a missed "must" elsewhere in the document would usually mean rejection. The reference warns that getting this backwards either kills a winnable bid or wastes an evening on a dead one.